# Worked example: tracing where a member's 500.00 USD limit comes from

An admin wants to know why a member of a Claude Enterprise organization is capped at 500.00 USD of usage credits a month. The Claude Enterprise Admin API, currently in public beta, answers this with two calls, both needing the `read:spend_limits` scope.

First, the admin lists effective limits, with the admin key in the `x-api-key` header:

```bash
curl "https://api.anthropic.com/v1/organizations/spend_limits/effective?limit=20" \
  -H "x-api-key: $ANTHROPIC_ADMIN_KEY"
```

This call returns 400 if the organization isn't on an Enterprise plan ("this endpoint is not supported for this organization type") or has usage credit billing off ("overage billing is not enabled for this organization"). It also returns 400 for a `limit` outside 1–1000, a malformed `user_ids[]` entry, more than 100 such entries, or a `page` cursor that is invalid, mismatched with `user_ids[]`, or from a different API version.

The member's row, a SpendSummary, reads:

```json
{
  "scope": { "type": "user", "user_id": "user_01AbCdEfGh" },
  "amount": "50000",
  "currency": "USD",
  "period": "monthly",
  "source": { "type": "seat_tier", "seat_tier": "enterprise_standard" },
  "spend_limit_id": "spl_01XyZaBcDeFgHiJkLmNoPq",
  "period_to_date_spend": "31402.5"
}
```

`source` names the scope that supplied `amount`. With a per-user override it would equal `scope`; here it points to a seat tier, so the limit is inherited.

Second, the admin fetches the configured limit named by `spend_limit_id`:

```bash
curl "https://api.anthropic.com/v1/organizations/spend_limits/spl_01XyZaBcDeFgHiJkLmNoPq" \
  -H "x-api-key: $ANTHROPIC_ADMIN_KEY"
```

The response is a SpendLimit, the limit configured at one scope level. It has `type` `"spend_limit"`, the `spl_` `id`, `scope`, `currency` (the ISO 4217 billing currency), `period`, and `amount` as a minor-unit string or `null` for unlimited. Its RFC 3339 `created_at` and `updated_at` show when the limit was first set and last changed.